Creators who want to sell digital products straight to their own audience are the users of Gumroad, an e-commerce platform. The business behind it works remote-first and takes a cooperative approach. Its founder and CEO is Sahil Lavingia. Anthropic profiled the company in a Claude Platform case study titled "Gumroad's customer support team ships code with Claude."